To keep replies in character, a pirate-themed escape-room hint bot writes the opening words "Arr, matey," itself and lets Claude continue. On Claude Haiku 4.5 the requests succeed, but no thinking blocks come back even though extended thinking is requested. On Claude Sonnet 4.6 the same requests are rejected.

The technique is called prefill: the request's final message has the `assistant` role. Claude 4.6 and later models and Claude Mythos Preview reject it. On other models, such as Claude Haiku 4.5 and Claude Opus 4.5, the Claude API accepts the prefilled request and serves it with thinking off, which explains the missing blocks. Removing the final `assistant` message fixes both symptoms: Claude Sonnet 4.6 has no prefill to reject, and Claude Haiku 4.5 no longer has its thinking turned off by it.